**Predefined and inline agents in Claude Managed Agents workflows**

Dynamic workflows, part of the Claude Managed Agents beta, let the agent that a session runs (the session agent) write a program that runs other agents. Each of those agents works in a session thread, and the thread's `agent` field shows which agent it runs. Two kinds can appear there.

A *predefined agent* is one that you listed in `predefined_agents`, inside `workflows` in the `multiagent` block. Its thread's `agent` field carries that agent's `id` and `version`. The thread of a subagent that you listed shows the same two values.

An *inline agent* is one that the workflow itself defines. Its `agent` field has `type` `inline`, with neither an `id` nor a `version`. Its properties come from two places:

| Property | Where it comes from |
| --- | --- |
| System prompt | Written by the workflow; it is not the session agent's |
| Name and description | Given by the workflow; the server assigns a name if there is none |
| Model | The session agent's model |
| Tools, MCP servers, skills | A subset of the session agent's |
| Tool permission policies | Kept by the tools |
| MCP credentials | Those that the session resolves for the servers |

The word "subset" needs care. An inline agent gets all of the session agent's tools, MCP servers, and skills, but the API makes no guarantee of that, so a client shouldn't depend on the full set.

Whichever kind of agent a thread runs, it works in the session's sandbox. All of a run's threads therefore see the same files, including those of any memory store that the session mounts. Conversation history is not shared, because every thread keeps its own.